**Email field. PHP. Claude structured outputs.**

*Property is `public string $email`. Want the schema to say it's an email, not just any string. Description text only, or something stronger?*

Something stronger exists: the `format` argument of the `#[Constrained]` attribute in the Claude PHP SDK sets a string format on the field.

```php
use Anthropic\Lib\Attributes\Constrained;
use Anthropic\Lib\Concerns\StructuredOutputModelTrait;
use Anthropic\Lib\Contracts\StructuredOutputModel;

class Subscriber implements StructuredOutputModel
{
    use StructuredOutputModelTrait;

    #[Constrained(format: 'email')]
    public string $email;
}
```

`format` belongs to the API-enforced group. The SDK leaves it in the schema that goes out with the request, and the API applies it. That sets it apart from string-length arguments such as `minLength` and `maxLength`, which the SDK removes from the sent schema, appends to the description, and validates against the response.